**We have dozens of schema files for different teams. If I put them all in one Agent Skill, does a sales query pay for the whole set?**

A sales task pays only for the files it needs. Agent Skills give Claude on-demand file access: the Skill is a directory on a filesystem, and Claude reads just what each task calls for. If a request requires only the sales schema, that is the single reference file Claude loads into context. The other schemas remain on the filesystem and cost zero tokens. Point to the files from `SKILL.md`, the Skill's main instructions, because Claude accesses bundled files when they are referenced.